Replacing the token of an MCP tunnel on Claude Platform (research preview) does not cut off live cloudflared connections. Those established before the change stay up, so you can redeploy the tunnel stack with the fresh token while the older connections drain. The previous token becomes invalid when its replacement is issued. In the Claude Console, you trigger the swap by opening the tunnel's detail page and clicking **Rotate token**.